**Review comments on a draft rollout plan for Claude artifacts (Enterprise plan)**

> Draft: "Organization settings allow installing artifacts as apps, so it will work on every laptop."

Not guaranteed. Installing artifacts as apps is in beta and is controlled both in organization settings and in device policy (MDM). When the two differ, Claude applies the stricter one, so check what the device policy says.

> Draft: "If we switch the app settings off, everyone has to reinstall and grant permissions again."

Please correct this. Turning a setting off closes apps that are open and stops the programs they started, with some documented exceptions. The installed apps and the permissions people gave are kept, and they resume working when the setting is turned on again.

> Draft: "With Enable artifact connectors on, viewers of a shared artifact use the author's connected apps."

It works the other way. That setting lets artifacts read from and write to connected apps, and every user connects their own, including in a shared artifact. Only a dashboard shared with live sharing differs: it shows results from the connection of the editor who shared it.

> Draft: "Artifact presence needs to be enabled before launch."

This task can be dropped unless someone turned it off. Artifact presence, which shows who else in the organization has an artifact open and the live activity in it, is on by default on Enterprise plans as well as Team plans. It does depend on Artifacts being on for the organization, and its switch is in Organization settings > Artifacts.